# Troubleshooting: an overnight batch with web search is still running in the morning

**What you see.** A team submits thousands of company-profile requests through the Message Batches API on the Claude API. Each request includes the web search tool, which lets Claude look up current web content. The batch takes longer to finish than the team expected.

**Likely cause.** Web search is supported in batches, so the tool does not need to be removed. However, the Batches API throttles web search requests for each organization in order to protect shared capacity. A large batch that triggers many searches might therefore need more time to complete.

**Check 1: find the limit.** Open the Rate limits page in the Claude Console at platform.claude.com/spending/rate-limits. It shows the web search rate limit for your organization.

**Check 2: measure search volume.** A Messages API response reports its search count next to its token counts:

```json
"usage": {
  "input_tokens": 6039,
  "output_tokens": 931,
  "server_tool_use": {
    "web_search_requests": 1
  }
}
```

Sending a sample of the prompts as regular Messages API requests and averaging `web_search_requests` gives an estimate of how many searches the whole workload asks for.

**Remedy.** If the limit is too low for the workload, contact sales from that same Rate limits page to request a higher one.

**Effect on cost.** A search made through a batch is priced the same as one made in a regular Messages API request. On the Claude API the rate is $10 USD per 1,000 searches, so 4,200 billed searches come to $42 by either route. Standard token costs for the search-generated content are charged in addition.